**I have a thread ID from a Claude Managed Agents run. Is there a top-level `/v1/threads` route where I can look it up?**

Threads are nested under their session, so you need the session's ID too. In Claude Managed Agents (beta), session threads belong to multiagent sessions: each thread is the event stream kept for a subagent. The `thread_id` comes after the session in the path:

```
/v1/sessions/{session_id}/threads/{thread_id}
```

Store the `session_id` alongside any thread ID you save. When you have only the session and want to discover its threads, call ListThreads:

```
GET /v1/sessions/{session_id}/threads
```

That list is paginated, so a single response may not hold every thread. The Python and TypeScript method for it is `client.beta.sessions.threads.list`.